Three kinds of text feed a sailing school's study assistant: the school's curriculum, the profile of the student who has logged in, and the question just typed. At present the code joins them with the student's profile on top, because that read most naturally.

Prompt caching on the Claude API reuses a prompt only from its start up to a `cache_control` marker, known as a breakpoint, and only while those bytes are unchanged. The layout therefore follows stability:

1. **Never changes:** the curriculum goes early, before any breakpoint. This is the global prefix.
2. **Changes per session:** the student's profile follows the global prefix and is cached per session.
3. **Changes per turn:** the question goes at the end, after the last breakpoint.

With the profile on top, every login changes the opening bytes and invalidates the curriculum behind it. Reordered, all students share the curriculum prefix.